Three configuration mistakes keep a self-hosted Claude Managed Agents server from starting. The first is a key in the settings file that the server doesn't know, and the error points to where it is. The second is a setting meant for one provider, store, or secret manager, for instance one marked `bedrock` only, while you run another. The third is writing into the file a setting labeled "environment only". Settings of the opposite kind, which have no variable at all, are labeled "file only".